**Arguments and return value of the Claude Tag domain `update` method in Python**

`client.beta.organization.claude_tag.bundles.domains.update(...)` edits a domain entry, which is an allow or block rule in a Claude Tag Bundle. The first argument is positional and is the entry's ID, which begins with `apr_`. `bundle_id`, `match`, and `action` are passed by keyword.

```python
client = anthropic.Anthropic()

domain = client.beta.organization.claude_tag.bundles.domains.update(
    "apr_01Tk7mWb4XcQ9dF2yLs8Vn3e",
    bundle_id="capp_011CZkZjLP1cWxj5EtMmdgbq",
    match={"ports": None, "methods": None, "path_patterns": None},
    action={"type": "block"},
)
```

The updated entry comes back, so `domain.action.type` shows its current action. The API is beta and Claude Enterprise only.